**Cleaning up after a reorganization**

Elena leads a web team that merged two repositories and reassigned several services over the past two months. Claude, working in the team's Slack channel, still refers to the retired repository and to the previous service owners.

Claude Tag memory entries written weeks ago can describe a repository, owner, or convention that no longer exists. The fix is to prune them: ask Claude in the channel to review its memory and drop the entries that no longer apply.

```text
@Claude review your memory for this channel and drop the entries that no longer apply.
```

For ongoing upkeep, Elena can set up a routine that repeats this review on a schedule, so it doesn't depend on someone remembering to ask. Weekly works well.